To leave a principal with no write route under `/v1/vaults` on Claude Platform on AWS, the AWS IAM deny has to cover new vaults (`POST /v1/vaults`), changes to a vault or its credentials (`POST /v1/vaults/{id}` and the credential write routes), archiving (`POST /v1/vaults/{id}/archive`) and deletion (`DELETE /v1/vaults/{id}`). In that order, the actions to deny are:

```text
aws-external-anthropic:CreateVault
aws-external-anthropic:UpdateVault
aws-external-anthropic:ArchiveVault
aws-external-anthropic:DeleteVault
```